**A pairing session on copied activities in the Compliance API Activity Feed**

A new engineer had a key for the parent organization and wanted the sign-ins of one linked organization. She added `organization_ids[]` to her request and asked a colleague why the entries she expected were absent.

**Colleague:** Sign-ins, sign-outs, and some setting changes are recorded a single time, for the parent organization. Linked organizations get copies. Your key covers the parent, and a parent key never returns copies, with or without that filter.

**Engineer:** How do I see those sign-ins, then?

**Colleague:** Drop `organization_ids[]` and the parent key gives you the originals. For the copies, use a key restricted to that one organization.

**Engineer:** Which sign-in types get copied?

**Colleague:** A member's organizations receive `sso_login_succeeded`, `magic_link_login_succeeded`, `social_login_succeeded`, and `user_logged_out`. Two failure types, `sso_login_failed` and `magic_link_login_failed`, go to the organizations of whichever member has the email address involved.

**Engineer:** And settings?

**Colleague:** Four security types and no others: `org_sso_toggled`, `org_domain_sso_enforcement_updated`, `org_connector_domain_guard_updated`, and `org_compliance_api_settings_updated`. Every organization that the setting applies to gets a copy, with one exception. If someone made the change from a particular organization's settings page, that organization has the original activity in place of a copy.

**Engineer:** Can the organization key show me last October's sign-ins?

**Colleague:** Not as copies. The feed doesn't backfill them, and nothing from before December 2026 has one.